**Q: All I have is join and leave times from a Zoom participant report. How do I work out the most people who were in the meeting at once?**

Turn the times into events and walk through them in order. The usage-reporting guide in the partner-built Zoom plugin, from Anthropic's `knowledge-work-plugins` repository, creates a +1 event at each `join_time` and a -1 event at each `leave_time`, sorts the events by time, and keeps a running total. The highest total reached is the peak concurrent attendance.

```javascript
function calculatePeakConcurrent(participants) {
  const events = [];
  participants.forEach(p => {
    events.push({ time: new Date(p.join_time), delta: 1 });
    events.push({ time: new Date(p.leave_time), delta: -1 });
  });
  
  events.sort((a, b) => a.time - b.time);
  
  let current = 0;
  let peak = 0;
  events.forEach(e => {
    current += e.delta;
    peak = Math.max(peak, current);
  });
  
  return peak;
}
```